**Q: Finance wants Zoom Phone usage charges and our network team wants call quality numbers. Which permission should I look at for a dashboard that serves both?**

Look at the classic OAuth scope `phone:read:admin`, described as "View all users' phone information". According to the Zoom plugin's Classic OAuth Scopes reference in Anthropic's knowledge-work-plugins repository, it covers three charge reports: Get call charges usage report, Get SMS/MMS charges usage report and Get fax charges usage report. On the quality and activity side, the same scope is associated with Get call QoS, List past call metrics, List call queue analytics, Get operation logs report and List an account's inbound blocked statistics.